Ines manages a team whose service loads Claude's JSON output directly, so a snippet that fails to parse is useless to them however thoughtful it is. Looking at their evaluation script, she asks whether a parse failure counts heavily enough in the final number.

Their script follows code-based grading from Claude Academy's "Claude with Google Cloud's Vertex AI" course, which averages two scores:

```python
score = (model_score + syntax_score) / 2
```

The `model_score` comes from the model grader and reflects content quality. The `syntax_score` comes from the code grader and reflects technical correctness. A plain average gives the two equal weight. That split is a simple approach and not a fixed rule: the weights can be adjusted according to what matters more for the specific use case. Ines can have her team weight `syntax_score` more heavily, while another team might favor `model_score` instead.